Hermoso Ad Research is a plugin listed in the Claude marketplace. Its purpose, according to its listing, is to research the ads and posts already working in any market, which covers both paid advertising and organic social posts. The plugin is read-only. Using it requires an account with Hermoso, and that account is free to start.